**Q: I wrote `screenshot` in my browser driver as an arrow-function class field. It compiles fine, yet the request shows it as `enabled: false`. What gives?**

The arrow function is the cause. In an Anthropic TypeScript SDK driver for the beta browser toolset (`browser_toolset_20260801`), a member written as an arrow-function field compiles but is not detected. It is sent to the API as `enabled: false`, the same as a member you never overrode. Write members as methods, as here, where `this.backend` is your browser client and `Beta` is the namespace import of `@anthropic-ai/sdk/resources/beta`:

```ts
protected override async screenshot(ctx: BetaToolsetCallContext, input: Beta.BetaBrowserScreenshotInput) {
  return { data: await this.backend.pngBase64(input.tab_id) };
}
```

You only need to override the members your backend supports. Any member left alone goes out as `enabled: false`.